**Quick check on the Claude API's beta cost analytics: `BetaAnalyticsCostMetrics` is per row, correct?**

Correct. `BetaAnalyticsCostMetrics` represents the cost of one row in the beta organization analytics cost endpoint, `/v1/organizations/analytics/cost`. That endpoint, called "Get Cost By Dimension," reports cost in USD over a date range and breaks it out by dimension. The metrics object is the counterpart of `BetaAnalyticsCostGroup`, which carries the dimension values for a row, among them `cost_type` and `token_type`. The group identifies how a row is broken out, while the metrics object gives what that row cost.